Right, down, possibly right again, then stop: those moves describe a Claude cost search on a very hard eval. Low effort on the starting tier misses the minimum score, so effort rises to medium on that tier, where a narrow pass is re-run before being accepted as incumbent. The search then drops to the mid tier at low effort, and if that fails it tries the mid tier at medium effort and ends there. This is the path of the model × effort walk when replayed on the measured frontier-hard migration.